**Q: What actually fills up the context in a long-running Claude agent?**

Three kinds of content pile up over a long-horizon run: the results returned by tools, the model's own reasoning, and the messages from users. All of them accumulate in the context window, the span of tokens the model works from. Left unmanaged, this ends in one of two ways. The agent hits the token limit, or you begin paying for context that is no longer helping the task. The second outcome is a cost even when the run never reaches the limit. For agents built on Anthropic's API, compaction, tool-result clearing and memory are three strategies with first-party support for managing this buildup.